Claude Code, when signed in through a Claude Console account, consumes API tokens, and those tokens are charged at standard API pricing. This billing rule applies specifically to the Console route into Anthropic's coding tool. A Console account is one of the ways to access Claude Code, alongside the Pro, Max, Ultra, Team, and Enterprise plans.